**Claude apps gateway for Claude Code cost control**

A Claude apps gateway is a gateway that your organization hosts itself. For Claude Code on Amazon Bedrock, Google Cloud's Agent Platform, and Microsoft Foundry it provides three things: per-user usage attribution, OTLP metrics with token counts, and per-user spend limits. It is one of three options for attributing Claude Code costs to individual developers on those providers, alongside OpenTelemetry export from developers' machines and an LLM gateway that tracks spend per key.